**Exact wording or a condensed account?**

A coding assistant whose user just pasted an error message may need that exchange exactly as written, while a looser chat may do fine with a summary of everything so far. The Claude API supports both outcomes when it summarizes a long conversation automatically. In the first case, the application pauses after the summary and places the latest turns, word for word, behind it. In the second, the summary is all that carries the older context forward. Both are ways of continuing after threshold compaction, a beta feature turned on by the `compact_20260112` edit.